# Questions about focus and input in Claude Code mods

A mod is a Claude Code plugin that can open panes, which are areas it draws in, with `$.ui.open`.

**How does a pane decline keyboard focus?**
It omits `focus`. The field takes only `true`, as do `closeOnEscape` and `holdToasts`, and `false` throws an error like `ui.open: focus is true or left out`. A conditional request adds the field when needed:

```javascript
const pane = { id: 'hello-tabs', title: 'Hello tabs' }
await $.ui.open(items.length > 0 ? { ...pane, focus: true } : pane)
```

**Can a pane fill the terminal?**
In fullscreen rendering, `placement: 'full'` asks for the whole terminal and keyboard focus. Two conditions apply: Claude Code v2.1.334 or later, and a call made in response to a command, prompt, or button press from the user.

**Why did `focus: true` do nothing in the VS Code extension?**
The chat panel grants the request only when three things hold together: the panel has focus, the prompt box is empty, and Claude is idle with no question waiting.

**Do button hotkeys work in that panel?**
No. A button there responds to a click, or to Enter once the button has focus.

**Can a mod restyle Claude's question dialog in VS Code?**
At `AskUserQuestion`, the render site for the dialog Claude opens to ask a question, the panel retains its own question card. The mod's elements appear above the card, and props handed to `next` leave the card unchanged.

**Will a mod's prompt suggestion show in the panel?**
It will not. `$.prompt.suggest` resolves with `isShown: false` in the VS Code panel, which saves the prompt box's dim suggestion text for suggestions from Claude.